After a rebrand, a meal-kit company renames several repositories and one whole GitHub organization. Its sync job still sends last month's saved names for Claude's repository access, and the requests begin failing.

Update Bundle Repositories in the Claude Tag API (a beta limited to Claude Enterprise organizations) generally refuses a former name in a Claude Tag Bundle's list. The error shows what changed. A renamed repository returns `400` with `repository_renamed`, and one transferred to another connected GitHub organization can return the same error. For a renamed GitHub organization, the former `owner/*` entry returns `repository_not_available`.

Refusal isn't guaranteed: there are exceptions if something else has taken the name, and an accepted former name can grant access to a different repository. The job should refresh its saved names from Get Bundle Repositories, which returns GitHub's current names.